IBISWorld is a plugin listed in the Claude marketplace on claude.com. Its listing sums up the offering in one line: "Financials, risk data and analysis on 50,000 industries". The page carries an "Add to Claude" link for adding the plugin, and it sits at the address claude.com/marketplace/plugins/ibisworld among the marketplace's plugin listings.